**Parameters ending in `[]` in the Claude for Government Analytics API**

A query parameter whose name ends in `[]`, such as `products[]` or `group_by[]`, accepts several values in the Analytics API (beta). Each value is given by repeating the parameter, as in `products[]=desktop&products[]=m365`. When calling with curl, add `--globoff` so that curl doesn't interpret the brackets:

```bash
curl --globoff "https://<claude-for-government-host>/gateway-api/v1/organizations/analytics/usage?starting_at=2026-10-31T00:00:00Z&products[]=desktop&products[]=m365" \
  -H "x-api-key: <your-admin-api-key>" \
  -H "anthropic-beta: analytics-usage-cost-2026-08-24"
```